A platform engineer at a logistics firm hosts her agents' tool execution on her own machine. That worked with one agent, but she now has a route-planning agent and a documentation agent that should reach different hosts, and both get the same network rules.

The anthropics/claude-quickstarts repository has a reference for this in `managed-agents/self-hosted-sandboxes/openshell-policy`. It builds on the `../openshell/` quickstart, which runs each Claude Managed Agents session's tools in an NVIDIA OpenShell sandbox and gives every session the same `policy.yaml`. The `openshell-policy` directory adds three things. A ceiling is a signed file per kind of agent stating the most network access its sessions may ever hold. A proof shows that a sandbox's policy allows nothing beyond that ceiling. A record logs every proof, decision, stop and policy change, with allowed and denied connections kept beside it.